An Enterprise plan user whose admin has set no organization default model may find that Claude Code's picker names a model they saved earlier with `/model`. The name comes from the choice recorded on their claude.ai account, which needs Claude Code v2.1.280 or later. That record is ignored when the model is unavailable to the account or excluded by model restrictions. The picker entry that can resolve to the recorded model, and that displays its name when it does, is the Default row.